**An organization's plugin refused after a mid-session policy change**

If an organization's own `user`-tier plugin in Claude Code is refused its name when registering a tool after policy changed mid-session, the refusal lasts until the session restarts. A policy change can trigger a load that folds again, seating the security mod afresh while the other plugins remain seated. The exemption for the organization's plugin rests on its id, and that id is heard only as the plugin is admitted. The mod in question is sec-default, and the event affected is `tool.register`.